Dreams carry a "Not eligible" status under both data handling programs listed for them in Claude Managed Agents. The HIPAA ineligibility is shared by all Managed Agents sub-features. Zero data retention (ZDR) differs in having one exception, which is self-hosted Managed Agents under Legacy ZDR. A dream is a research preview job in which Claude reviews past session transcripts and an existing memory store to produce a reorganized store.